Failing to uphold moderation standards and violating the Code of Conduct are the two grounds on which a moderator in the Model Context Protocol (MCP) community can lose the position, and the Core Maintainers are the ones who may remove that person. Leaving by choice is allowed at any time. This is the removal rule for the Community Moderator role in SEP-2148 (MCP Contributor Ladder, 2026-01-15), a Final proposal preserved as the record of the accepted design.